# Code review: a proposed CLAUDE.md for a TypeScript project

A teammate proposes this CLAUDE.md, the instruction file that Claude Code loads into every conversation.

```markdown
# Project instructions
- Use TypeScript strict mode.
- Never modify the database schema.
- Run the linter every time you save a file.

## PR review checklist
- Check that new code has tests.
- Check naming and error handling.
```

**Strict mode line: approved.** The team wants Claude to use TypeScript strict mode across the whole project. Because CLAUDE.md is present in each conversation, this is the correct place for the instruction.

**Schema line: approved.** A constraint of this kind is an always-on instruction. CLAUDE.md is meant for such constraints, along with project-wide standards that always apply and the team's framework preferences and coding style.

**Linter line: move it to a hook.** A hook in Claude Code is an automated operation triggered by an event. An operation that should run on every file save is a job for one, and running a linter each time Claude saves a file is a standard example. Hooks are likewise the option for validation before specific tool calls and for automated side effects of Claude's actions. Rewriting this line as a skill would not be the fix, since hooks suit this work better than skills do.

**PR review checklist: move it to a skill.** A skill is a set of instructions that loads on demand. The checklist for pull requests is not needed in context while someone is writing new code. Packaged as a skill, it activates when a user asks for a review.

After these changes, only the first two lines remain in CLAUDE.md.